Priya Raman has just taken over infrastructure at a logistics startup, and she wants a list of every place her Anthropic organization sends its traces, pulled into the same configuration she uses for everything else. The Anthropic Terraform provider has a data source for this, named `anthropic_beta_telemetry_destinations`. A telemetry destination is a registered OTLP/HTTP endpoint that can receive trace deliveries from the API, and the data source returns the destinations in `items`, a read-only attribute list.

```hcl
data "anthropic_beta_telemetry_destinations" "all" {}
```

Running `terraform init` installs the provider from the Terraform Registry when the configuration uses `source = "anthropics/anthropic"`, which is the only official source address. Priya should also plan around the provider's status: it is in public beta, and Anthropic says there may be breaking changes that require updates to her configuration.